A requirement of 1,000 certified practitioners applies to the highest tier in Anthropic's Claude Partner Network. A firm at that level is called a Global Premier partner. Both the figure and the tier's rank were stated in the August 25, 2026 announcement that Bain & Company was joining the network, which described Global Premier as the top tier.